A classroom paraprofessional prepares materials for a small group. Last month a printed number line lost its final label at the edge, and the paper shapes she cut out were the wrong size. She wants to know what to expect from worksheets made with Claude.

The `k12-lesson-differentiation` skill in the GitHub repository anthropics/k12-teacher-skills sets rules for both on its printable pages. A number line or other drawing keeps its end labels and marks inside its own box with room to spare, since whatever touches the edge is cut off. Cut-outs are drawn at true size. The skill also tells Claude to put nothing on a page that only works on a screen, because these pages are exported to PDF and printed for students to use on paper.